Aisha maintains a helper in the Anthropic Python SDK and wants its requests to be identifiable in telemetry. She would also like to tidy up an older label whose spelling she dislikes.

CLAUDE.md in anthropics/anthropic-sdk-python covers this under helper telemetry headers. Values of the `x-stainless-helper` header come from a function that takes a tag:

```python
helper_header("<tag>")
```

Its `StainlessHelperHeaderValue` Literal type is shared with the other SDKs. When several layers of headers have to be combined, she uses `merge_headers`, which appends helper tags instead of overwriting them, so one helper's tag doesn't replace another's.

A new tag is written in hyphenated lowercase. The older label has to stay as it is: the guide says not to rename an existing tag, because telemetry matches on it.